Summarizing information, answering questions, and writing text that reads as human are abilities of AI models that have many parameters and learned from enormous quantities of text. Such a model is a large language model, abbreviated LLM. One of these underlies Anthropic's Claude, after fine-tuning (further training on additional data) and training with reinforcement learning from human feedback, or RLHF.